Enterprise Admin API keys are created in claude.ai, and a Claude Enterprise (claude.ai) organization sends one when it calls the Claude Admin API. The core set of Admin API resources includes members, invites, workspaces, API keys, service accounts and others, but only part of that set applies to an Enterprise organization: the members endpoints, the invites endpoints and the organization info endpoint.